# Retrospective: The Fastest Claude API Configuration Did Not Ship

*An illustrative account of a measured latency search, in which many latency changes for a Claude API workload are weighed on an eval.*

**What happened.** The search chose configuration A as its best result within the cost limit, with B and C in its tied set. The plan limited a second wait alongside the one being shortened. At the final re-run, a fresh full pass, A cleared the quality bar but broke that limit.

**The replacement.** Failing either test at the final re-run costs a result its place. The team took B, the next in the tied set, and re-ran it. With no tie to draw on, the next eligible configuration would have been taken and re-run in the same way.

**What was not re-measured.** Several configurations from the early sweep had only one pass. Since they were neither a result nor the baseline (the current setup), they stayed at one pass, and the report marked them indicative.

**The hand-over.** The user received both results, their ties and the baseline in one comparison: seconds at the chosen percentile, the second wait, quality, cost per task and the number of full passes. Each result listed its kept changes with their shares, meaning the movement when a change alone is removed. One of B's changes had never been removed when the search ended, so the report showed that change's own measured ratio and labeled it so. No extra runs were billed to fill that line.

**After cutover.** The user chose B. Once it was live, the team checked the production timing logs at the same percentile that the search had chosen to measure.